**Redirects and timeout on the Claude Desktop bootstrap request**

The bootstrap request, which Claude Desktop sends to an organization's bootstrap server to fetch the user's configuration, never follows redirects. Any `3xx` answer counts as an error. The rule protects the bearer token in the request: if redirects were followed, an open redirect on the same origin could send the token elsewhere. The request also has a time limit, and it times out after 30 seconds.